After a failed update, a parking-payments team wrote rollback code to undo whichever repository changes had half-applied to Claude's Slack access. Their request looked like this:

```json
{"repositories": ["acme/*", "acme/meters"], "read_only_repositories": ["acme/billing"]}
```

The rollback has nothing to undo. Update Bundle Repositories in the Claude Tag API (beta, Claude Enterprise organizations only) stores nothing if it refuses any entry, so the Bundle, which grants Claude its access, keeps its earlier lists. This body breaks two rules. The write access list, `repositories`, can't contain `owner/*` together with a repository of that owner, which rules out `acme/*` beside `acme/meters`. The read-only list can't name a repository that write access covers in the same request, and `acme/*` covers `acme/billing`. Naming repositories individually satisfies both rules:

```json
{"repositories": ["acme/meters"], "read_only_repositories": ["acme/billing"]}
```